ACH bank transfer, as offered on self-serve Claude Enterprise plans, is a push-based payment method. The organization starts each transfer itself, from its own bank's interface, and sends the funds to Anthropic's virtual bank account number, abbreviated VBAN. New self-serve organizations can choose ACH instead of a credit card when they create the organization, and payments on self-serve plans are in USD only.